Can a Claude request that defines tools be processed in bulk at the batch price? Yes, as long as it avoids async tools, meaning the wait tool and `status` on a `tool_result`. Requests with images (vision) or caching qualify too, along with most other Messages API features, though `stream`, `speed`, `fallbacks` and `max_tokens: 0` are also ruled out. That is the scope of feature support in the Message Batches API, which processes requests asynchronously.